**My Claude Code sessions fill up with side work, and on hard problems I wish it would put in more effort. Any tricks?**

*I've been using it for about a month and mostly just type requests into one long conversation.*

Subagents, which are separate agents that Claude Code hands individual tasks to, help with both complaints. When you want Claude to throw more compute at a problem, append the words "use subagents" to the request:

```
> find the cause of the failing build, use subagents
```

For the clutter, offload individual tasks to subagents. Doing so keeps the main agent's context window clean and focused on the work you care about.